**Q: How do I find the `claude_proj_` IDs for tagging projects through the Admin API?**

List them with this Analytics API call:

```
GET /v1/organizations/analytics/apps/chat/projects?date=YYYY-MM-DD
```

The date must be at least one day old. Results include only projects that had chat activity on that date, so a project nobody chatted in that day won't be returned; choose a date when it was active. The call needs the `read:analytics` scope, which means turning on the Analytics API and adding that scope to your key.

These are the IDs the Admin API uses to set project tags (beta, Claude Enterprise plans), and they differ from the ID in a project's URL. Paths and names may change during the beta.